Among its "Instructions for Claude," the GEO/SRA Data Acquisition reference of the nextflow-development skill in Anthropic's bio-research plugin includes one about recommendations and one about finishing. Claude is to suggest an appropriate genome and pipeline, basing the suggestion on the study's organism and data type. Once data preparation is complete, Claude is to return to the workflow in the skill's main SKILL.md file.